Two tokens are involved when a SPIFFE workload authenticates to the Claude API: the JWT-SVID that it presents as proof of identity, and the Anthropic access token that the token exchange hands back. The Anthropic SDK renews the second one on its own ahead of expiration. To change how long each access token remains valid, edit the federation rule; the relevant field is `token_lifetime_seconds`, which governs the access token and leaves the JWT-SVID's lifetime alone.